The add-personalization skill, part of the Claude marketplace plugin Create Listing for Etsy, sets up personalization fields on an Etsy listing. A field can be a name to engrave, a choice list or a photo upload, and it comes with clear instructions and an optional extra price. The skill is meant for sellers of custom or personalized items.